**Can Claude Cowork data go into our observability tools?**

*We already run an observability stack. Can Cowork activity from our Claude Enterprise organization feed into it, and would we get anything on cost?*

It can, through OpenTelemetry. A Claude Enterprise organization can use OpenTelemetry to stream Claude Cowork events into the observability tools it already uses.

The events include four details for each request: the model, the token counts, the estimated cost, and the duration. Note that the cost figure is an estimate, and that this stream covers Cowork events. For activity per member by day, look at the Analytics API, which only your Primary Owner can turn on and create a key for.